A DevOps contractor has installed a candidate Claude Code release on one test laptop and pointed it at his client's LLM gateway, the proxy that forwards Claude Code requests to the model provider. He needs to know what failure to look for before approving the release for everyone.

One specific signal matters: a `400` error whose message names a new field. New Claude Code releases add `anthropic-beta` values and request body fields, and a gateway that hasn't kept up shows `400` responses in its log once the newer version is in use. He sends messages from the test laptop and searches the gateway log for those errors. If he finds one, the remedy is to make the gateway forward `anthropic-*` headers and request bodies verbatim. A clean log doesn't finish the review, because some version-dependent changes raise no error.